**I started a `/loop` and scheduled a couple of things in Claude Code, and now I've lost track of them. Where do I see what's running in the background, and how do I kill one?**

Open `/tasks`. Claude Code 2.1.329 (November 19, 2026) added the current session's scheduled tasks, its `/loop` wakeups, the goal and the conversation's forks to that list. Pressing x on an item stops it, and Claude Code asks you first.

That release also changed how background work is counted. The `/tasks` header and the background count in the footer became one number that covers shells, monitors, MCP calls, agents, workflows and scheduled tasks, so the figure includes more than shell commands.